Go code that refers to error types from the Anthropic Go SDK (anthropic-sdk-go) needs the right package prefix. The error objects `RateLimitErrorObject`, `OverloadedErrorObject`, `GatewayTimeoutErrorObject`, `AuthenticationErrorObject`, `PermissionErrorObject`, `BillingErrorObject`, `InvalidRequestErrorObject`, `NotFoundErrorObject` and `APIErrorObject` all live in `shared`. So do `ErrorResponse`, `ErrorObjectUnion` and `ErrorType`, the last of which serves as both a response type and a params type. For the error code type, the prefix changes and the name is `anthropic.ErrorCode`.

```go
var response shared.ErrorResponse
var object shared.ErrorObjectUnion
var errorType shared.ErrorType
var code anthropic.ErrorCode
```